A front-end developer named Hana has a folder called `my-plugin` containing a `greet` skill, and she wants a short Node script that runs it and shows what Claude replies.

The TypeScript Claude Agent SDK does this with `query()` from `@anthropic-ai/claude-agent-sdk`. She lists the folder in the `plugins` option with `type: "local"`, the only type the SDK accepts, and sends the namespaced skill name, plugin first, as the prompt:

```typescript
import { query } from "@anthropic-ai/claude-agent-sdk";

for await (const message of query({
  prompt: "/my-plugin:greet",
  options: {
    plugins: [{ type: "local", path: "./my-plugin" }]
  }
})) {
  if (message.type === "assistant") {
    console.log(message.message.content);
  }
}
```

She iterates over the messages from `query()` with `for await`. Claude's reply arrives in messages whose `type` is `"assistant"`, and the content is nested at `message.message.content`.